Receipts is a Claude Code plugin that appears in the Claude plugin marketplace. It generates a personal Claude Code impact report, a write-up of one person's own work with Claude Code. The marketplace listing names two intended uses for the report: justifying usage to a manager, and supporting a self-review.